# Test plan: the history mirror of a streaming Python tool runner

**Component under test.** A wrapper around `client.beta.messages.tool_runner(..., stream=True)` in the `anthropic` Python SDK. It copies every turn into its own `history` list, because the runner offers no `params` read from which the conversation could be recovered. After a streaming `ValueError`, the wrapper starts another runner from that list.

```python
for stream in runner:
    for event in stream:
        show(event)
    message = stream.get_final_message()
    history.append({"role": "assistant", "content": message.content})
    if message.stop_reason not in ("tool_use", "pause_turn"):
        break
    result = runner.generate_tool_call_response()
    if result is not None:
        history.append(result)
```

**Case 1, ordering.** Record the calls made for one turn. Expect the final-message read first, the assistant append second, the `stop_reason` check third, and the tool response last, only for a turn that continues.

**Case 2, paused turn.** Simulate `stop_reason == "pause_turn"`. A paused turn has no matching `tool_result` user turn, so the method yields `None`. Expect `history` to gain the assistant turn alone, with no `None` entry.

**Case 3, complete pairs.** Simulate two `tool_use` turns followed by a failure. Expect each assistant turn to be followed by its tool results. The Claude API rejects a history in which a continued turn is missing its tool-result half, so a gap here breaks the restart.

**Case 4, unparseable input.** Make the per-turn stream raise `ValueError` partway through a tool input. Expect the tool function's call count to stay unchanged, since the runner never invokes a function on input it could not parse. Expect the exception to emerge from the inner event loop and the restart to begin from the recorded `history`.